**Q: Every week I write one status note for the execs and a different one for engineering, and it eats my time. Does Anthropic's Product Management plugin help with that?**

It does, through the `/stakeholder-update` command. This command in Anthropic's Product Management plugin generates weekly, monthly, or launch status updates tailored to the audience, whether executives, engineering, or customers. It pulls context from connected tools.

The plugin's example workflow shows a weekly update for an exec team: context comes from the project management tool, chat, and docs, and the result is an executive summary with progress, decisions, risks, and next milestones. A related skill, `stakeholder-comms`, covers update templates by audience, risk communication, and decision documentation.